Zoom's Video SDK and Meeting SDK are different integration surfaces, so a macOS preflight begins by establishing which one is in use. The app should be a Video SDK custom session flow, with its interface and state following session events instead of meeting semantics, and any wrapper platform needs checks that its JavaScript and native bridge are synchronized. The Zoom plugin for Claude, in Anthropic's knowledge-work-plugins repository, places these points in step 1 of its Video SDK macOS runbook, named Confirm Integration Surface.